# Troubleshooting: the Claude Desktop readiness check prints `Result: NOT SUPPORTED` on Linux

**Applies to:** Claude Desktop on third-party (3P) on Linux, which is in beta, on x64 or Arm64.

**Background.** Claude Desktop runs a virtual machine on the device for tasks, in which Claude works with local files and tools. The readiness check is a small program that stands alone, needs no installation or sign-in, and confirms whether the device can run that virtual machine. It can be run before Claude Desktop is installed.

**Symptom.** On a Linux machine that doesn't have Claude Desktop yet, the check ends with:

```
Result: NOT SUPPORTED
```

**First, confirm how it was run.** The check belongs in a terminal, started from the folder holding the downloaded file, and without `sudo`:

```bash
chmod +x cowork-readiness-check && ./cowork-readiness-check
```

**A cause to rule out.** The check prints `Result: NOT SUPPORTED` for as long as the QEMU and UEFI firmware packages are missing. On a machine without them, this output appears until they are installed.

**Fix.** Claude Desktop for Linux is a `.deb` package installed with `apt` from Anthropic's repository, and this command brings in the QEMU and UEFI firmware packages by default:

```bash
apt install claude-desktop
```

Run the check again afterward. A ready device prints `Result: SUPPORTED`.

**If the result doesn't change.** The virtual machine also needs working hardware virtualization and device access, and the check verifies these along with the CPU architecture.

**What a pass leaves open.** The check does not look at the distribution or its version. Claude Desktop on 3P requires Ubuntu 22.04 or later, or Debian 12 or later.